**Decision Guide: Which MCP Server Does claude-automation-recommender Suggest?**

MCP servers connect Claude Code to external tools. The claude-automation-recommender skill, part of Anthropic's claude-code-setup plugin, pairs each codebase signal with a server.

| If the project has... | Recommended server | What it offers |
|---|---|---|
| Popular libraries (React, Express, etc.) | context7 | Live documentation lookup |
| A frontend with UI testing needs | Playwright | Browser automation and testing |
| Supabase | Supabase MCP | Direct database operations |
| Convex | Convex MCP | Live deployment introspection, running queries and mutations, managing env vars and logs |
| PostgreSQL or MySQL | Database MCP | Query and schema tools |
| A GitHub repository | GitHub MCP | Issues, PRs, actions |
| Linear for issues | Linear MCP | Issue management |
| AWS infrastructure | AWS MCP | Cloud resource management |
| A Slack workspace | Slack MCP | Team notifications |
| Memory or context persistence | Memory MCP | Cross-session memory |
| Sentry error tracking | Sentry MCP | Error investigation |
| Docker containers | Docker MCP | Container management |

A single project can match many rows at once, so the number of servers recommended follows a separate rule. For a general request covering every automation type, the skill tells Claude to surface only the top 1-2 most valuable automations per category, so as not to overwhelm the user. A project with React, PostgreSQL, GitHub and Docker would therefore still receive one or two MCP picks in a general report.

When the user asks about one specific type, the instruction changes. A request for MCP servers alone calls for focusing only on that type and offering 3-5 recommendations.